**My script takes a model ID from a config file and then tries to skip Claude's reasoning step. Some IDs come back with a 400. Can I catch this before the call goes out?**

Yes. Look the model up in Claude's Models API first and read `capabilities.thinking.types`. Each value there has a `supported` flag. A Messages API request whose `thinking.type` is a value with `supported` set to `false` returns a 400 error.

Two values turn off up-front thinking: `"disabled"` and `"between_tools"`. A given model accepts one of them or neither. Have your script read the flags for the configured model, send the value marked as supported, and skip turning off thinking when both flags are `false`.